**Anthropic told us our customers apply to them directly for EFS. Do we still vet each one and flag their profile?**

You skip both steps. Where eligibility is required, a platform offering Enterprise Frontier Safeguards (EFS) normally checks each customer and marks the customer's user profile, the API record that identifies their requests, as eligible. Once Anthropic has told you that your customers apply directly, you don't check them and you don't mark them.

Custody differs too. In this arrangement every customer holds their own bucket, where their safety data goes, and their own key. The steps to follow are those in "Onboard a customer who applies to Anthropic." EFS for customer traffic is in beta.